**Alert-rule proposals (On-Call Kit)**

The alert-rule proposals policy in the ONCALL.md file of Anthropic's On-Call Kit requires proposals to be paste-ready: monitor JSON, Terraform, PromQL or UI steps for the team's alerting tool, never prose. Two install modes exist. The default, "human installs", has Claude draft and a human paste, so the kit stays fully read-only. The opt-in alert-editor extension lets Claude create new rules after per-rule approval in the channel. It is additive only: no existing rule may be modified, deleted or silenced. Every write is logged to `lessons.md`, and the credential is noted in `STACK.md`.